**Q: Where do I start when making a Claude skill?**

Begin by clarifying what problem the skill solves, before you write anything. A skill is a set of custom instructions for Claude, written in a SKILL.md file, and Anthropic's guide to creating Skills makes understanding the core requirements its first step. It suggests asking four questions: What specific task does this skill accomplish? What triggers should activate it? What does success look like? What are the edge cases or limitations?

Strong skills, the guide says, address concrete needs with measurable outcomes. It prefers "Extract financial data from PDFs and format as CSV" to "Help with my finance stuff" because the first specifies the input format, the operation and the expected output.